Text that is rendering incrementally from a Claude Managed Agents stream can stop partway through a message, with the full message appearing only later. This is expected when the server is under load and drops the remaining `event_delta` events for that message. What was already received has no gaps in it; it is an unbroken opening portion. The complete content comes in the buffered `agent.message`, and a client should take its final text from there, never from the collected deltas. The behavior is the best-effort limitation of live previews.